**Getting ready to audit an agent from Claude Code**

An updated Claude Code installation and an `ant` CLI configured for the workspace your agent belongs to are what you need before auditing that agent's security settings. The CLI quickstart shows the setup. These steps prepare you for the Claude API skill's check of a Claude Managed Agents (beta) agent, its environments, and its vaults, which is started with this command:

```text
/claude-api managed-agents-secure
```